A security operations manager at an energy company faces two complaints during a Claude Enterprise rollout. Policy breaches in chats come to light long after they happen, and investigators cannot line up Claude activity with their other security signals.

SentinelOne's integration with the Claude Compliance API, the interface security platforms use to monitor Claude, has a component for each. Prompt Security scans every prompt and response against the organization's policies and flags violations in real time. Singularity AI SIEM (security information and event management) correlates Claude activity across security telemetry to accelerate investigation, detection, and response.

Prompts and responses are available through the Compliance API for Claude Enterprise and not for Claude Platform. She asks the Primary Owner, the only role able to do so, to enable the API under Organization settings > API, then has a key created and connects the instance to SentinelOne.